**Q: I've been told the SearchFit SEO plugin comes with eleven skills that switch on by themselves. Is that right, and which ones are they?**

Yes, that's correct. The SearchFit SEO plugin for Claude Code includes 11 auto-activating skills, meaning that the relevant skill starts on its own when a request calls for it. The eleven are:

1. SEO audit
2. Technical SEO
3. On-page optimization
4. Broken link detection
5. Internal linking
6. Schema markup
7. Content strategy
8. Content briefs
9. Keyword clustering
10. AI visibility tracking
11. Content translation

Separately from these skills, the plugin also has 3 autonomous agents.